**Q: An OAuth authorization server that we listed names a token endpoint on a different host. Will self-hosted Claude Managed Agents call it automatically?**

Only if that host is in `mcp.allowed_hostnames`. Listing an OAuth authorization server for workload authorization grants lets the Managed Agents server connect to it, but the token endpoints that it names are reached only on hosts in that setting. The same condition covers the token endpoints that refresh `mcp_oauth` vault credentials.

The neighboring integrations also depend on your choices. The server connects to the MCP servers that you allow, and to the Git hosts that you allow for the repositories that sessions use. Add the token endpoint's host to `mcp.allowed_hostnames` if you want the server to contact it.